Claude Code's self-hosted Agent Proxy needs outbound access to further services when it uses its cloud identity, a secret manager, OAuth 2.0 client credentials, or JWT bearer credentials. Allow the services that it calls for them, which include:

- AWS STS and Secrets Manager
- Google Cloud's token hosts and `secretmanager.googleapis.com`
- each OAuth credential's token URL

For a Google Cloud service account key that comes from a secret reference, allow `oauth2.googleapis.com`.